**Q: I assumed each plugin eval case runs once on whatever model I normally use. Is that right, and can I change it per case?**

Not quite. `claude plugin eval` in Claude Code (v2.1.269 or later) runs each case 3 times per arm by default, where an arm is one side of the comparison between your plugin and a no-plugin baseline. The case's `runs` field changes that count and accepts 1 to 50. Passing `--runs` on the command line overrides it.

The `model` field picks the model for the agent under test. When it's unset, the child session that runs the case uses its default model, and the `--model` flag overrides the field. Every run is a real model call counted against your plan's usage or API bill.

```markdown
---
runs: 5
---
```